A capacity checklist with only two lines, creates at or below 300 per minute and reads at or below 1,200 per minute, is incomplete for an agent deployment. Those lines cover the per-organization endpoint limits of Claude Managed Agents, currently in beta. Two more lines belong on the list, because passing the first pair does not lift them: the organization's spend limits and the organization's usage-tier rate limits, both of which remain in effect.